**Launch week for Claude Enterprise was great, but I'm worried that interest will fade. What keeps it going?**

Recurring feedback and current training do most of that work. Anthropic's administrator guide recommends periodic user surveys, usage analytics reviews and roundtables with champions (the early adopters who drive adoption on their teams) to surface what's working and what needs attention. Refresh your training materials quarterly so that they reflect new features and the lessons you have learned. Also build Claude onboarding into your standard new hire orientation, so that people who join after launch are introduced to Claude Enterprise too.